**Q: I spotted `claude-office-inflight` in the add-in's storage. How long do its records last, especially if Office closes mid-task?**

Records in this Claude for M365 store are tied to a running tool call. Each is deleted when its tool call ends, or when the user stops Claude, starts a new chat, or opens a saved conversation. It is also deleted while Claude waits for the user to answer a question or approve an action, then written again afterwards.

If Office or the add-in closes or reloads during the call, the record stays behind. It is deleted the next time a Claude for M365 add-in that uses the same store opens, once more than 10 minutes have passed since the call began.